**Q: My manager asked how much more we'd spend moving Claude Sonnet 5.6 calls from global to US-only inference. Is it a flat fee, or only on output tokens?**

It's a multiplier, and it hits every token category. On Claude 4.6 and later models, Claude Sonnet 5.6 included, a request with `inference_geo: "us"` is priced at 1.1x the standard rate for input tokens, output tokens, cache writes and cache reads. Requests with `inference_geo: "global"` stay at standard pricing.

Because all four categories scale alike, the same usage that costs $1,000 in tokens under global routing costs $1,100 when it runs US-only. In the Python SDK you can confirm where a call ran:

```python
client = anthropic.Anthropic()

response = client.messages.create(
    model="claude-sonnet-5-6",
    max_tokens=1024,
    inference_geo="us",
    messages=[{"role": "user", "content": "Draft a release note."}],
)
print(response.usage.inference_geo)
```